Running the same tunnel on several VMs is possible because MCP Tunnels, Anthropic's private-beta link between Claude and private-network MCP servers, accepts the same token and certificates on every replica. Under Docker Compose, each host gets a copy of the `mcp-gateway/` directory. Its `tunnel-data/` subdirectory holds sensitive material, including `ca.key` (the CA private key) and `tunnel-token`, so secure storage is worth considering for those two files. Bringing the containers up takes `docker compose up -d`, preceded by `export TUNNEL_TOKEN=$(sudo cat tunnel-data/tunnel-token)`, which loads the token into the `TUNNEL_TOKEN` variable.